`auto_stop` is an option on the mid-level work poller for Claude Managed Agents self-hosted environments, spelled `autoStop` in the TypeScript SDK and `AutoStop` in the Go SDK. It posts a stop signal after the poller's iterator exits. Set it to `False` when your orchestrator launches a container per session and that container owns the stop call.

```python
async for work in client.beta.environments.work.poller(
    environment_id=environment_id,
    environment_key=environment_key,
    auto_stop=False,
):
    ...  # launched container owns the stop call
```